# How to move a workspace to `anthropic_beta_workspace` in Terraform

The Anthropic Terraform provider, which is in public beta, has two resource types for one kind of object. `anthropic_workspace` and `anthropic_beta_workspace` manage the same workspace. The second type carries the arguments that are still in beta, and it adds `inference_data_privacy`, the argument that attaches External Storage. Manage any given workspace with one of the two types, never both.

**With Terraform 1.7 or later**

1. Write the `anthropic_beta_workspace` resource block for the workspace.
2. Add a `removed` block for the old `anthropic_workspace` address, and put `lifecycle { destroy = false }` in it.
3. Add an `import` block for the new `anthropic_beta_workspace` address.

**Before Terraform 1.7**

1. Run `terraform state rm` on the old address.
2. Run `terraform import` on the new address.

**The shortcut that does not work**

Editing the existing `resource` block so that only its type changes does not move the workspace. The result of that edit depends on `deletion_protection`, the boolean argument that decides whether Terraform refuses to destroy or replace the workspace. While it is on, the plan fails. While it is off, the plan archives the workspace and creates another one.

On `anthropic_beta_workspace`, `deletion_protection` defaults to `true`. Destroying or replacing a workspace archives it, and Terraform refuses both actions while the argument is on. When you do intend to destroy or replace the workspace, set `deletion_protection` to `false` and apply that change first, before the destroy or replacement.